# Migrating beta user profiles code to Anthropic Python SDK 2.18.0

Version 2.18.0 of the Anthropic Python SDK, released on 2026-12-07, reshaped the beta user profiles resource. The resource stopped sending a beta value by default, where a beta value is the dated string that selects a beta version of an API. It took on the same fields as the generally available resource, with `policy_attestations` as the one extra, and it kept its enrollment URL method.

**Step 1: replace the removed fields.**

| Removed in 2.18.0 | Replacement |
|---|---|
| `trust_grants` (and its type) | `programs` |
| `external_id` | `external_user_details.reference_id` |
| `external_user_onboarded_at` | `external_user_details.onboarded_at` |

Imports of the `trust_grants` type have to go as well.

**Step 2: remove old beta values.** Passing `user-profiles-2026-08-18` or `user-profiles-2026-09-04` made the API return that older format. The SDK's 2.18.0 types do not describe it, so a leftover value produces responses that do not match the types in use.

**Step 3: opt in to attestations where they are used.** Reading or writing `policy_attestations` required the beta value `platform-efs-attestation-2026-11-05`. Each attestation value is an object, and null withdraws it.

**Step 4: adopt the additions.** The release added `programs`, `enforcement_status`, `enforcement_actions`, and a filter on enforcement status when listing profiles. It also brought three eligibility list methods: list, retrieve and download. Those methods sent `platform-efs-attestation-2026-11-05` themselves, so their callers had no beta value to add.